Slides for a meetup talk are nearly done. The speaker built a chess-coaching app in which a quick model annotates games and occasionally asks a stronger one for a lesson plan. One slide sums up the feature's data handling with a single checkmark beside both "zero data retention" and "HIPAA," because she assumed the first implied the second.

That slide needs a correction. Her app uses the advisor tool, the beta Claude Platform feature that lets an executor model consult a higher-intelligence advisor model mid-generation. Its two statuses differ. For zero data retention (ZDR) it is eligible, with restrictions for Covered Models such as Claude Opus 5.6, which require 30-day data retention unless the organization qualifies to use them with ZDR. For HIPAA it is not eligible. She splits the line in two: "ZDR: eligible, restrictions apply to Covered Models" and "HIPAA: not eligible," both for `/v1/messages` with the `advisor` tool.